The schema validator in a car-wash chain's staffing app rejects every agent run record, because it expects the cost field to be a decimal number of dollars. The records come from Claude Managed Agents (beta), where a session's `usage` object reports cost in `list_cost`:

```json
"list_cost": {
  "amount": "187",
  "currency": "USD"
}
```

Here `amount` is a string, and it holds a whole number of cents, so "187" means $1.87. The validator should accept a string plus a currency code, and the app can convert afterward, as in this Python line applied to the parsed JSON:

```python
dollars = int(session["usage"]["list_cost"]["amount"]) / 100
```

The figure is cumulative: it covers everything the session has consumed so far, priced at public list rates. Fetching the session after it goes idle gives the latest value.